Outcomes are a Claude Managed Agents feature that tells a session what the finished result should look like and how to measure its quality. The agent iterates toward that target while a grader, provisioned automatically and running in a separate context window, checks the artifact against a rubric, a markdown document of per-criterion scoring. The feature's status is beta, and that status is the same on every model. Choosing a different supported model, such as `claude-opus-5-5` in place of `claude-sonnet-4-6`, does not take outcomes out of beta.